# Support thread: "I switched thinking off and Claude Sonnet 5.5 still sends thinking blocks"

**Customer:** Our travel agent runs on `claude-sonnet-5-5` through the Claude API. Sending `{"type": "disabled"}` got a 400, so we followed the error and changed to `between_tools`. Responses now contain `thinking` blocks anyway. Did the setting fail?

**Engineer:** It worked, and the error you received predicted this. Its full text reads:

```text
To turn thinking off on this model, send "thinking": {"type": "between_tools"} instead of {"type": "disabled"}. The model does not think before responding. The short updates it writes between tool calls come back as thinking blocks.
```

Those blocks are progress updates, meaning notes that Claude Sonnet 5.5 writes between tool calls. They hold summary text and are not reasoning done ahead of the answer.

**Customer:** Can we strip them before the next request?

**Engineer:** No. Return them unchanged, together with everything else in that turn.

**Customer:** What if the system prompt says "never think"?

**Engineer:** Leave that line out. An instruction against thinking raises the chance that internal tags such as `<thinking>` appear in the text, both on Claude Sonnet 5.5 with `"between_tools"` and on Claude Opus 5 with thinking off.

**Customer:** Our fallback models are Claude Opus 5 and Claude Haiku 5.5. Is the setting the same?

**Engineer:** The value differs: those two use `{"type": "disabled"}`. The effort ceiling is shared, because each of the three needs `high` effort or lower while thinking is off. Your Claude Sonnet 5.5 fields can look like this:

```json
{
  "thinking": {"type": "between_tools"},
  "output_config": {"effort": "high"}
}
```